An organization that wants every new Claude Code on the web session to begin in an environment shared with the organization has had a way to require that since the week of December 14–18, 2026. Anthropic's changelog limits the control to Team and Enterprise plans and to the Owner role. The Owner enforces it by switching off personal cloud environments.